Claude Sonnet 3.7 reached retirement on February 19, 2026. From that date, all requests to its model ID, `claude-3-7-sonnet-20250219`, returned an error. Anthropic's recommended upgrade was Claude Sonnet 4.6. Researchers had one further option: they could request ongoing access to the retired model through the External Researcher Access Program, described at https://support.claude.com/en/articles/9125743-what-is-the-external-researcher-access-program.